Hana's logging script loops over everything her Python Agent SDK agent sends back. She wrote branches for the user's input and for Claude's replies, but objects keep arriving that match neither branch, and she wants a complete list of what to expect.

That list is the `Message` type, the union of all possible messages in the Python Agent SDK. The `query()` function returns an `AsyncIterator[Message]`, so each item it yields is one of seven types:

```python
Message = (
    UserMessage
    | AssistantMessage
    | SystemMessage
    | ResultMessage
    | StreamEvent
    | RateLimitEvent
    | ConversationResetMessage
)
```

`UserMessage` holds user input, and `AssistantMessage` holds a response made of content blocks. `SystemMessage` carries metadata, while `ResultMessage` is the final message with cost and usage information. `StreamEvent`, `RateLimitEvent` and `ConversationResetMessage` complete the set. Hana's logger covered two of the seven, so five types were falling through.